**Q: So if I want clinical-note-extract to flag a number reported in the wrong unit, I have to declare the expected unit in the check myself. Correct?**

Correct. In Anthropic's clinical-note-extract skill, part of the anthropics/healthcare repository, the worker that reads a note captures a number's unit as written. To have mismatches flagged, put the expected unit in `check.unit`. This belongs to the `range` check, which takes `min`, `max` and an optional `unit`. The validation pass flags a `value` outside `[min, max]` and flags a unit mismatch. The skill's FEV1 example sets bounds of 5 and 150 with a percent unit:

```json
"fev1_pct": { "desc": "FEV1 as percent of predicted, post-bronchodilator if both reported",
              "check": {"kind": "range", "min": 5, "max": 150, "unit": "%"} }
```